# Troubleshooting: `content` is `null` in List Memory Versions results

**Applies to:** the beta Claude API endpoint `GET /v1/memory_stores/{memory_store_id}/memory_versions`, which returns `memory_version` objects recording changes to the memories in a store.

**Symptom:** a version comes back with `"content": null` where you expected the memory's UTF-8 text.

Three causes are possible, and the neighbouring fields tell them apart.

| Cause | `content_sha256`, `content_size_bytes` | `path` | Telltale field |
|---|---|---|---|
| Basic view | populated | populated | neither of the signs below |
| Deletion | `null` | populated | `operation` is `deleted` |
| Redaction | `null` | `null` | `redacted_at` is set |

**Basic view.** The `view` parameter decides whether a `memory` or `memory_version` includes its `content`. Retrieve operations default to `full`, whereas list, create and update operations default to `basic`. Add `view=full` to the list request, and expect at most 20 versions per page in that view. If you only need to tell versions apart, `content_size_bytes` and `content_sha256` (a lowercase hex SHA-256 digest, 64 characters long) are filled in under either view.

**Deletion.** The version that records a delete has no text, size or hash, and changing `view` does not alter that. Look at the version just before it, which records the size and hash of the deleted content for as long as it is retained.

**Redaction.** Once `redacted_at` holds an RFC 3339 time, `content`, `path`, `content_size_bytes` and `content_sha256` are all `null`. The `created_by` field keeps its original value. A `null` `path` is a reliable test for this case, since `path` is `null` if and only if `redacted_at` is set.